# Design note: tokens and access in Claude Code's Telegram and Discord channels

Claude Code channels are plugins whose MCP servers push chat messages into an open session. They are a research preview for claude.ai or Console API key authentication with feature-flag fetching on, they are absent from Amazon Bedrock, Google Cloud's Agent Platform and Microsoft Foundry, and Team and Enterprise organizations must enable them. Setting up the Telegram or Discord channel involves two separate concerns: the bot's token and control over who may message the bot.

## The token

Each user brings their own credentials. A Telegram token comes from BotFather: send it `/newbot`, pick a display name plus a unique username ending in `bot`, and it returns the token. A Discord token comes from the Discord Developer Portal.

Both plugins accept the token in two ways:

| | Telegram | Discord |
|---|---|---|
| Command | `/telegram:configure <token>` | `/discord:configure <token>` |
| File written | `~/.claude/channels/telegram/.env` | `~/.claude/channels/discord/.env` |
| Environment variable | `TELEGRAM_BOT_TOKEN` | `DISCORD_BOT_TOKEN` |

The command runs at the Claude Code prompt and saves the token to the file. The variable is the alternative, and it has to be set in the shell environment before Claude Code launches.

## Who may send messages

Access is handled by pairing, once the session has been restarted with `--channels` and the plugin's MCP server reconnected. On Telegram, any message to the bot produces a pairing code, which the user carries back to Claude Code:

```
/telegram:access pair <code>
/telegram:access policy allowlist
```

The first command pairs the account. The second locks access down so that this account is the only one able to send direct messages.